Kwame inherited a Python function from a colleague and must make it callable by Claude on Amazon Bedrock. He is staring at the signature, unsure how to begin describing its inputs:

```python
def process_data(ids, profile, primary_id, value):
    pass
```

The goal is a JSON schema, the description that tells Claude what arguments a tool function expects. The first step in creating one is to write a dictionary of all the function's keyword arguments, each filled with sample data. For `process_data`, the sample looks like this:

```python
{
    "ids": [1],
    "profile": {"active": True},
    "primary_id": "abc",
    "value": 20
}
```

Here `ids` is a list containing 1, `profile` has `active` set to `True`, `primary_id` is `"abc"` and `value` is 20. Kwame then converts this dictionary to JSON, generates the schema with an online converter, and adds descriptions to the properties.